Right after deploying, a developer at a language-tutoring app lists the agent pods and has nothing to inspect, because nobody has started any work. She wants to confirm that sandboxes use plain containers on the reserved machines.

Checking a `runc` setup of self-hosted Claude Managed Agents starts with running a session, so that a sandbox starts. Two commands follow:

```bash
kubectl get runtimeclass runc
kubectl -n cma get pods -l anthropic.com/role=sandbox \
  -o custom-columns=NAME:.metadata.name,RUNTIME:.spec.runtimeClassName,NODE:.spec.nodeName
```

The first looks up the RuntimeClass, the Kubernetes object that selects the runtime and nodes for sandbox pods, and should show `runc` as the handler. The second should list the session's pod with `runc` under `RUNTIME` and one of the sandbox nodes under `NODE`. Those are the nodes labeled `cma.anthropic.com/sandbox-node=true` and reserved for sandboxes alone.